**What does Anthropic's Small Business plugin actually ask a business owner during setup?**

The onboarding checklist of the `smb-onboard` skill, part of the Small Business plugin in Anthropic's anthropics/knowledge-work-plugins GitHub repository, lists seven interview questions. They cover industry and business type ("What kind of business do you run? Give me the one-liner."), team size including the owner, the top three headaches, the tools already in use day to day, and the preferred check-in cadence, which can be daily, weekly, or only when the owner asks. The last two are the website and brand look and the output format the owner wants, both of which are handled through steps of the plugin's `brand-style` skill.